**Q: We're comparing models for a hardware product. What tipped Gambit Robotics toward Claude for its cooking device?**

Reasoning, context and tone were the deciding factors. Anthropic's case study reports that Gambit Robotics evaluated several AI models before choosing Claude for its core product, a device that guides home cooks in real time. The requirements came from the conditions of a kitchen: partial camera views, occlusions (objects blocked from the camera's sight), heat changes, and users who talk in the middle of an action. Gambit needed a model able to reason through that ambiguity without hallucinating or over-correcting. The model also had to hold an entire cooking session in memory.